**Supplying plugin options when installing from the shell**

Someone installing a Claude Code plugin from a shell prompt won't be asked for its `userConfig` values, since the shell install never prompts for them. The values can be given on the command line instead, and Claude Code saves them. Each option gets its own `--config KEY=VALUE` flag on `claude plugin install`, for example `--config api_url=https://example.com` for a plugin that declares an option named `api_url`.